Turning off URL fetching for a Claude Managed Agents agent in PHP, C# or Java means building the `web_fetch` override from its dedicated type and placing it in the `configs` of `agent_toolset_20260401`. The PHP form is `BetaManagedAgentsWebFetchToolConfigParams::with(enabled: false)`. The C# form is `new BetaManagedAgentsWebFetchToolConfigParams { Enabled = false }`. Java attaches an entry with `.addConfig(BetaManagedAgentsWebFetchToolConfigParams.builder()...build())`, where the desired settings go between `builder()` and `build()`.